An endpoint, a parameter or a behavior that your Linked billing app depends on today can be different later. That possibility comes from the status of Claude Platform OAuth, the service behind these apps: it is prerelease software and might not suit production use. Two sets of terms govern it, the Service Specific Terms and the agreement that you have with Anthropic, such as the Commercial Terms of Service. Anthropic calls this status a Beta Service.